A bakery chain runs two Claude API projects: an order-taking assistant for customers and an internal tool that drafts marketing copy. The developer has written a crude counter that pauses the marketing tool when it gets busy, and hopes to give the order assistant extra headroom as well.

Claude Platform replaces the counter with workspace limits. A workspace separates a project, environment, or team within an organization, and each one can have custom spend limits and rate limits that protect against overuse and keep resources fairly distributed. With the marketing tool in its own workspace, the developer caps its monthly spending at `platform.claude.com/spending/spend-limits` and its request or token rates at `platform.claude.com/spending/rate-limits`.

The second hope won't be met this way. Workspace limits can hold a workspace below the organization's limits, but they can't raise those limits for the order assistant or anything else.